An MCP server, meaning a server built on the Model Context Protocol that exposes tools, resources, and prompts to Claude, runs in one of two places. A local MCP server runs on the user's device, and a remote MCP server is hosted on the internet. The location determines which integrations the server suits: local fits desktop integrations and local tools, while remote fits web services and cloud applications.